A software team lead learns that a partner organization publishes a whole collection of Claude add-ons. She would like to browse the collection from inside the app instead of asking for files one at a time.

What she wants is a plugin marketplace, a catalog of plugins from another source. Plugins are packages that add capabilities such as skills and slash commands to Claude. Claude for Government includes no public marketplace, but in Claude Desktop she can add one if her administrators let users add plugin marketplaces. She goes to **Plugins** and selects **Add > Add marketplace**. Adding it does not guarantee that it will load: whether the marketplace can be downloaded depends on her agency's network and on the settings her administrators choose.